**Five mistaken beliefs about Claude API limits**

*"Sending half the requests with `inference_geo: "global"` doubles capacity."* It adds nothing. Requests marked `"us"` and `"global"` use the same rate limit pool, whether the parameter is written `inference_geo`, `inferenceGeo` (Java, PHP), or `InferenceGeo` (C#, Go).

*"`input_tokens` is the size of the prompt."* It covers only what follows the last cache breakpoint. Add `cache_read_input_tokens` and `cache_creation_input_tokens` to get the total. A response showing `input_tokens: 50` can represent 200,050 tokens of input when a 200k-token document is cached.

*"Cached tokens are free."* Cache reads are exempt from the default input tokens per minute (ITPM) limit, which lets a 2,000,000 ITPM limit carry 10,000,000 total input tokens per minute at an 80 percent hit rate (2M uncached, 8M cached). They are still charged at the cache read rate, a fraction of the base input price.

*"Claude Mythos runs under the Claude Fable limits."* Mythos 5.2, Mythos 5.1, and Mythos 5 share a separate set of limits. The Fable figures apply to Fable 5.2, and separately to Fable 5.1 and Fable 5 together: 500,000 ITPM and 100,000 output tokens per minute (OTPM) on the Start tier, 1,500,000 and 300,000 on Build, and 4,000,000 and 800,000 on Scale.

*"The spend limit editor can lift the monthly cap."* At `platform.claude.com/spending/spend-limits` in the Claude Console, **Adjust limit** or **Set limit** beside **Monthly spend limit** accepts a value for controlling costs, and that value cannot exceed the current tier's cap.